**Q: We brought our own CA and key to a Claude Enterprise MCP tunnel. It expires in four months, so I figure I have until the last week to swap it. Right?**

No, your deadline is much closer than that. When you supplied a certificate authority (CA) and its key, the replacement has to be finished more than 90 days before the CA's expiry date. With four months left, you have roughly a month to complete it.

For tunnels where you didn't supply a CA and key, the deadline is the expiry date itself. In either case, the tunnel stack doesn't renew the CA for you, and requests through the tunnel fail once the CA expires.